To let users sign in to the Claude Office add-in through an Entra app registered in their company's tenant, the app must list the addresses that sign-in returns to. Web and Mobile/desktop are the wrong platforms for these entries; the right one is Single-page application (SPA), chosen from the Authentication page with Add a platform. Two entries go there, according to the claude-for-msft-365-install plugin: `https://pivot.claude.ai/msal-redirect.html` and `brk-multihub://pivot.claude.ai`.